**Q: Can changes on Claude's Security posture page flow into our SIEM, or does someone have to watch the page by hand?**

Nobody has to watch it manually. Anthropic's Compliance API can be used to get changes on the Security posture page into your SIEM (security information and event management system) and into other security tools.

An integration for this follows the rules that apply across the Compliance API. Endpoints live under `/v1/compliance/*`, and every request sends the `anthropic-version` header with an available version, such as `2026-10-21`. All of those endpoints share a rate limit of 600 requests per minute for each parent organization (for each organization, in the case of a standalone Claude Console organization). What you can reach depends on your credential's type and scopes.